**Sometimes Claude Code gives me an artifact page and sometimes a document. What decides which one I get?**

The kind of work decides it. Claude Code 2.1.311 (October 26, 2026) improved the Artifact tool's choice between the two formats. Explainers and visual or interactive work become artifact pages. Documents are for writing that people keep editing or pass around. Under that split, an interactive walkthrough of how your caching layer works fits an artifact page, while a proposal that teammates will revise and circulate fits a document.